**Q: Starting a new project on the Claude API. Which Opus is the current one, and does it cost more than the last?**

Claude Opus 5.6 is the current Opus and also the default model. It succeeds Claude Opus 5.5 without a price change: $4 per million input tokens (MTok), $20 per million output tokens, and $0.20 per MTok for prompt-cache reads. The context window holds 1M tokens, and a response can run to 128K output tokens. Thinking, the reasoning the model does before answering, is always on for Claude Opus 5.6. The `effort` setting defaults to `medium` on this model, so a request that doesn't set effort runs at that level.